While filling in a deployment config for a subtitle-translation tool, a developer hunts for a dated name for Claude Sonnet 5.6, expecting something shaped like the `claude-sonnet-4-20250514` he used before. The tool ships to customers on several clouds, and his config has a separate blank for each.

No dated name exists. The Claude Sonnet 5.6 ID is fixed, with no date suffix and no separate alias, and most platforms share it:

| Platform | Claude Sonnet 5.6 ID |
| --- | --- |
| Claude API | `claude-sonnet-5-6` |
| Claude Platform on AWS | `claude-sonnet-5-6` |
| Claude Models on Google Cloud (Anthropic managed) | `claude-sonnet-5-6` |
| Claude Models on Google Cloud (Google managed) | `claude-sonnet-5-6` |
| Microsoft Foundry | `claude-sonnet-5-6` |

One value fills all five blanks. Amazon Bedrock is the exception: on its `bedrock-runtime` endpoint the ID is `global.anthropic.claude-sonnet-5-6`.